Ingrid, a marketing engineer, was given a private link to an analytics service, with a long jumble of characters in its path. When sign-in fails in Claude Code, the error hides most details and shows only `from the MCP SDK for` and a redacted address.

The service is an MCP server. Claude Code treats a server URL that has a query string or a long random-looking path segment as possibly secret, so it redacts the sign-in errors the MCP SDK raises for that server before showing or logging them. Different MCP SDK errors take this same shape.

One candidate is "Refusing to send credentials to non-https token endpoint". The redacted message can be that error only when the server's OAuth token endpoint uses `http://` at an address other than `localhost`, `*.localhost`, `127.0.0.1`, or `::1`. If Ingrid's endpoint uses HTTPS, the cause is another error.